Library patrons were the first to notice that a county library system's new-arrivals roundup had gone missing. The systems librarian wants monitoring to catch the next miss before they do.

The roundup is a scheduled deployment, an agent run at set times by the library's self-hosted Claude Managed Agents server. The release's archive includes an alert rule for scheduled runs that start no session. Set it up in this order:

1. Send the server's metrics to Prometheus.
2. Load the `CMAScheduledRunsMissed` rule from `monitoring/prometheus-alerts.yaml` in the release's archive.

When the alert fires, look for `deployment_id` in the server's log to identify the scheduled deployment involved.

The rule covers runs that start no session. A run whose session starts counts as a success even if a model call then fails, so checking for finished work still means reading the session history.